**Q: Just starting out here. What does `createMcpExpressApp()` do for me when I run an MCP server on my own machine?**

`createMcpExpressApp` is part of the Model Context Protocol (MCP) TypeScript SDK, in the `@modelcontextprotocol/express` package. It creates the Express app, and for a server bound to localhost it validates the `Host` and `Origin` request headers. The TypeScript authorization example uses it and listens on port 3000 at `127.0.0.1`:

```typescript
import { createMcpExpressApp } from "@modelcontextprotocol/express";

const app = createMcpExpressApp();

app.listen(3000, "127.0.0.1", (error) => {
  if (error) throw error;
});
```

Routes are added between those two calls. Token checking is handled separately by `requireBearerAuth` from the same package, which the example attaches to the `/mcp` route.